If an installed SDK offers no constant for Claude Sonnet 5.6, the fix is to update that SDK to its latest version. The constant matters because every Messages API migration to this model begins by swapping out the previous identifier. A project on Claude Haiku 4.5 drops `claude-haiku-4-5`, one on Claude Sonnet 4 drops `claude-sonnet-4-20250514`, and one on Claude Sonnet 5.5 drops `claude-sonnet-5-5`. What replaces it depends on the platform; on the Claude API, the new model ID is `claude-sonnet-5-6`.